The no-path rule in Claude Managed Agents (Beta for web domain restrictions) is stated for one tool, `web_fetch`. A domain in that tool's `allowed_domains` or `blocked_domains` list on the agent toolset cannot include a path, so `example.org` fits the rule and `example.org/news` does not. The rule is one of the differences between Managed Agents and the Messages API, which shares the field names.